**Content shows up earlier, but the answer seems later**

*After adjusting how thinking is displayed on our Claude API calls, people see something sooner. Support says the real reply feels delayed, though. Can both be true?*

Both can. The `display` field on the thinking configuration controls what streams while the model thinks, and a display setting can make the answer itself arrive later even as it puts content on screen earlier. Record three timings side by side:

- **Time until the user first sees anything**, the main metric for display changes.
- **Time to first text**, when the answer begins.
- **Time to finish**, when the response is complete.

Compare all three before and after the change. If the first improved while the other two slipped, your support team's impression matches the data.